**Turning on a network restriction after the tunnel is live**

Say a tunnel has been serving traffic and you now want to adjust its NetworkPolicy. Anthropic's Helm chart for MCP tunnels, in research preview on Claude Platform, treats that as a routine change, like editing routes or scaling replicas: update `values.yaml`, then upgrade. To keep a small edit from unexpectedly bringing a newer chart along, always name the chart version with the `--version` flag.

```bash
helm upgrade mcp-tunnel \
  oci://us-docker.pkg.dev/anthropic-public-registry/charts/mcp-tunnel \
  --version 2.1.0 -n mcp-tunnel -f values.yaml
```